Update Service Account in the Claude API can be called with curl as follows:

```bash
curl https://api.anthropic.com/v1/organizations/service_accounts/$SERVICE_ACCOUNT_ID \
    -H 'Content-Type: application/json' \
    -H 'anthropic-version: 2026-10-21' \
    -H "Authorization: Bearer $ANTHROPIC_API_KEY" \
    -d '{}'
```

`$SERVICE_ACCOUNT_ID` is the ID of the account to update, and the `anthropic-version` header is optional. Despite its name, `$ANTHROPIC_API_KEY` must hold an OAuth access token with the `org:admin` scope, because Admin API keys are not accepted here.